A sports-recap site writes match reports with the Claude Messages API, rewrites its archive through the Message Batches API, checks scores with the web search tool, and runs one research agent on Claude Managed Agents. Its developer wants a single request that returns the throughput ceilings for all four.

The Rate Limits API covers three of them. Its `/v1/organizations/rate_limits` endpoint, part of the Admin API, returns the limits applied at the organization level for the Messages API and its supporting resources. Every entry in the response stands for one rate limit group: a model group (several model versions sharing one set of limits), the Message Batches API, or the web search tool.

The research agent's numbers will be absent. Limits for other products, such as Claude Managed Agents, are not included, so the developer should not read a missing entry as a bug in the script.